Getting from a list of unverified leads to a legal analysis takes a clinic student five steps, and `/memo`, which scaffolds the analysis, is the last, run only after the student has the rule. Before it come a secondary source for the framework, the primary statutes with a check that citations are current, searches for the leading cases, and a citator check that everything is good law prior to reliance. The sequence is printed in the research roadmap defined by `research-start`, a legal-clinic plugin skill in Anthropic's claude-for-legal repository.